Looking up Make connections or teams from Claude is covered by list and get tools only. A list tool and a get tool exist for each: `connections_list` with `connections_get`, and `teams_list` with `teams_get`. These four are the only connection and team tools among the 24 named in the Claude marketplace listing for the Make plugin.